**Q: What has to be in place before customers can pay for their own Claude usage in my product?**

You're describing Linked billing, a feature of Claude Platform OAuth (beta), and it has requirements on both sides.

On your side there are two:

1. An OAuth app, which is your product's registration with Anthropic.
2. An identity provider that issues tokens to your back end.

On the customer's side there is one: a Claude organization that pays Anthropic directly. Having an OAuth app alone isn't sufficient, so plan for the identity provider from the start, and check how a prospective customer's Claude organization pays before you promise them Linked billing.